Before a company-wide rollout, a site reliability engineer named Olu has a list of requests: stress the Claude sign-in service without calling a model provider, show a message at login, narrow the model choices, give contractors different settings, and feed the monitoring stack.

Each item maps to an optional section of the Claude apps gateway's `gateway.yaml`:

- `load_test_mode`: load testing the gateway without calling a model provider
- `login_notice`: a notice developers see when they sign in
- `models` and `auto_include_builtin_models`: an admin-curated model list and per-upstream IDs
- `managed`: managed settings policies by identity provider (IdP) group
- `telemetry`: OTLP forwarding to an observability stack

Enabling `telemetry` also requires `listen.public_url` to be set. Whichever of these sections Olu omits takes its defaults.